**`--restricted` sessions and messaging in Claude Code**

The `--restricted` flag gained a limit on messaging in Claude Code 2.1.359 (January 5, 2027). After that release, a session started with the flag could message only its own subagents and its own teammates, except from cloud sessions. To let a restricted session message more than those recipients, name the SendMessage tool in the `--tools` option.